A new Remote Control session in Claude Code can be missing the messages that came earlier in the conversation. Remote Control lets a phone or browser continue a session running on your machine. The earlier messages are omitted when Claude Code has shown `Previous session is unavailable — run /remote-control to start a new one` and you recover without restarting Claude Code beforehand. Local work is not interrupted by that message, because the session continues without remote access. The recovery step, which creates a fresh remote session for the account currently logged in, is typing `/remote-control` at the prompt.